**`BetaRefusalFallbackMiddleware` and `BetaFallbackState` in the Anthropic Python SDK**

`BetaRefusalFallbackMiddleware` provides client-side fallback for refused turns, such as Claude Fable 5 classifier blocks. It is installed once on the client with a list of fallback models, and `client.beta.messages` is then called as usual inside a `BetaFallbackState`. The middleware manages the fallback content blocks in conversation history and stores the model that accepted the turn in the state, which pins later turns to that model.

```python
from anthropic import Anthropic, BetaFallbackState, BetaRefusalFallbackMiddleware

client = Anthropic(
    middleware=[BetaRefusalFallbackMiddleware([{"model": "claude-opus-4-8"}])],
)
state = BetaFallbackState()

with state:
    message = client.beta.messages.create(
        model="claude-fable-5",
        max_tokens=1024,
        messages=[{"role": "user", "content": "Hello, Claude"}],
    )
print(f"served by: {message.model}")
```